# Decision guide: do Contextual Embeddings suit a RAG project?

With Contextual Embeddings, Claude writes a short context for each chunk of a document, and that context is embedded with the chunk. The questions below draw on the Claude Cookbook contextual retrieval guide published September 13, 2024.

**Is search latency the concern?** Contextualization adds no step at query time. It runs once, at ingestion, when the vector database is built. HyDE (hypothetical document embeddings) is the contrasting case, since it slows each search.

**Is sending the whole document with every chunk affordable?** Prompt caching on the Claude API is what makes it practical. The request for a document's first chunk stores the full text in the cache for a small premium, and requests for the remaining chunks read that text from the cache at a discount.

**Can the pipeline group chunks by document?** The savings come from handling all chunks of one document sequentially. The guide's cache lasts 5 minutes, which it describes as plenty of time to get through a document's chunks.

**What budget is realistic?** The guide's September 2024 example came to $1.02 per million document tokens. That figure assumed 8k-token documents, 800-token chunks and 100 tokens of generated context, so a corpus with other proportions should be estimated separately.

**Does the embedding model have room?** Fixed input token limits exist on some embedding models. Should results get worse after context is added, the longer chunks may be truncated, and a model with a larger context window is worth considering.

The technique fits a project that can accept a one-time ingestion cost, process documents one by one, and embed the lengthened chunks in full.